Check the scope of your Claude API key when configuring the Anthropic Ruby SDK. If it is a personal or service account key whose scope is the organization, requests made with it need to state the workspace. You supply that workspace's ID in a request header, and the header's name is `anthropic-workspace-id`.